An engineer disables an encryption key, sends a test request to Claude a few minutes later, and receives a normal response. That success does not show that the workspace is unaffected. On Claude Platform, traffic may continue for as long as one hour after the key is disabled or revoked, and then the workspace's requests begin to fail. This behavior applies to a customer-managed key that had already taken effect on the workspace before it was revoked or disabled.